**How to build an account plan the way `generate-account-plan` prescribes**

These are the five steps that the `generate-account-plan` command gives Claude. The command is part of the partner-built Common Room plugin in Anthropic's anthropics/knowledge-work-plugins repository.

**Step 1: Research the account in full.** Follow the plugin's account-research skill. Collect all available first-party (product), second-party (community) and third-party (intent) signals, and add CRM data, scores and RoomieAI research.

**Step 2: Map the stakeholders.** Sort the company's contacts by member score in descending order and fetch the top 5. Assign each of them to one category: Champion, Economic Buyer, Influencer, End User or Unknown.

**Step 3: Analyze engagement.** Pull the organization's activity and identify the trends in it.

**Step 4: Decide whether to search the web.** This step is supplementary. Skip it when Common Room's data is rich. Run it when the data is thin or when the user asks for it, and limit it to the last 30 days of company news on funding, acquisitions, product launches, leadership changes and competitive moves.

**Step 5: Synthesize.** Combine all the data into a structured account plan. If the user's company context is available, as described in `references/my-company-context.md`, tailor three parts of the plan to the user's product and ICP (ideal customer profile): the executive summary, the opportunities and the action items. The tailoring is conditional on that context being available.